**Q: We're planning a Claude Enterprise rollout and I have a long list of admin settings. Is there a sensible way to group them, and does order matter?**

Group them into five connected decisions: Structure & Identity, Access, Governance, Spend and Visibility. Order matters because Structure comes first. It defines your groups, and the other decisions attach their settings to those groups. Access covers which Claude products and connectors a group gets, Governance covers how its customizations are built and shared, and Spend covers settings such as its cap. Visibility reads across all of it, for example by showing adoption group by group. Settle how many organizations you run and how your groups are drawn first, so that the later settings have groups to attach to.